A craft brewery sells tasting tours, and its developer already has a Python function that adds a tour to the staff calendar. He wonders how Claude could trigger that function when a visitor types a request.

Tool use on the Claude API handles this in four steps, and the function keeps running in the brewery's own code:

1. The first request carries the user message plus a `tools` array that defines the function, for example `create_calendar_event`.
2. When Claude (here `claude-opus-5-6`) determines that a call is needed, it returns a `tool_use` content block holding the tool name, a unique `id` and the structured `input`.
3. The brewery's code executes the function with that input.
4. A second request delivers the output in a `tool_result` block whose `tool_use_id` matches the `id`.

Claude then writes a natural-language answer that the visitor can read.